The `effort` frontmatter field in a Claude Code skill or subagent markdown file overrides the effort level while that skill or subagent runs. The effort level tells the model how many resources to spend, and this field scopes the choice to one skill or subagent. Frontmatter is the metadata block at the top of the markdown file, and the relevant line looks like this:

```yaml
effort: low
```